**Q: Timebase Historian plugin: it's just a bundle of skills, nothing else, right?**

Not quite. The Timebase Historian plugin in the Claude marketplace includes six skills plus one more component, named Historian. The marketplace listing marks Historian with the label "Sends data to another service." The six skills are analyze-history (reading and analyzing process history), connect (linking Claude Code to a Timebase Historian MCP server), find-tags (locating datasets and tags), manage-tags (creating datasets and adding or editing tags), tag-naming (reading and writing tag names under ISA conventions) and write-values (entering time-series values into existing tags).